A pull request for a camping-gear recommendation app is labelled "UI polish, skip quality run". It turns on streaming for Claude API calls, changes the thinking `display` field (what streams while the model thinks), and enables eager input streaming, which shows a user-defined tool's long input while the model is still writing it.

The author is partly right: these three levers change how long the wait feels more than how long it is, and they aim to do so without changing what the model can do. The label is still wrong, because no kind of latency lever skips the eval, the app's test of answer quality. Before merging, the team runs that eval as it would for a prompt trim or a model change. It also times the first visible output, with time to first text and time to finish beside it, since a display setting can delay the answer itself.